An on-call engineer for a warehouse inventory assistant is paged about a failed memory cleanup, although every input store and conversation is still in place. The cleanup is a dream, the research-preview Claude Managed Agents job that reorganizes a memory store using past sessions, and some failures come from the pipeline itself. The `error.type` value tells them apart:

| `error.type` | Cause |
| --- | --- |
| `timeout` | The pipeline ran past its runtime budget |
| `internal_error` | The pipeline failed in an unclassified way |
| `memory_store_org_limit_exceeded` | The organization reached its memory-store cap while the pipeline was provisioning working storage |

Other values describe input problems, such as `input_memory_store_too_large`. The published set of dream errors is non-exhaustive, so the alerting code needs a fallback branch that reports any `error.type` it does not recognize.